**Are Managed Agents rate limits per API key, per agent, or something else?**

*We have three teams building on Claude Managed Agents inside one organization. Does each team's agent get its own request allowance?*

No. Claude Managed Agents (in beta, with the beta header `managed-agents-2026-04-01`) applies its endpoint rate limits to each organization, so your three teams draw on the same allowance. There are two separate limits, split by the kind of operation. Create endpoints, such as the ones that make agents, sessions, and environments, allow 300 requests per minute. Read endpoints, such as retrieve, list, and stream, allow 1,200 requests per minute. When you plan capacity, add up the create calls and the read calls of all three teams separately, then compare each total with its own limit.